The Brand Voice plugin's `discover-brand` skill covers the case where a platform is connected but returns permission errors. It gives Claude two instructions for this situation: note the gap, and continue with the other platforms. A permission error on one platform therefore does not end the search for brand materials. Brand Voice is a Tribe AI plugin for Claude Cowork.